**The sandbox's execution role and S3 resources**

The sandbox's execution role, meaning the role of the sandbox that `environment_id` names, needs the S3 permissions in a Claude Managed Agents session on Amazon Bedrock (beta API). It is not the role in `execution_identity`. For an `s3_mount` folder, the role must be able to list and read the folder in both `read_only` and `read_write` mode. For an `s3_object` file, it must be able to read the object. A folder that the role can write but not read can mount while empty, then fail at every start with `s3_access_denied_error` once it holds a file.